Anthropic's cost-and-intelligence measurements for the Claude Platform are based on the list prices in effect when each test ran. They will drift as models and prices change. Three properties of a workload also shift them: its escalation rate, how cleanly its tasks split into parts, and the length of its transcripts. For these reasons, cost and quality should be measured on the workload that will actually run.